**I thought the cost goal for a Claude ticket router would be some fixed dollar amount per ticket. Is that how the sample benchmarks are framed?**

The sample cost threshold is relative. It calls for a 50 percent reduction in cost per classification, on average across 100 tests, compared with your current routing method. The companion accuracy threshold is 95 percent out of 100 tests.

Both figures are examples, and your requirements may call for different ones. Their purpose is to let you judge empirically, impartially and at scale which method is best for you and what needs to change to fit your requirements. To calculate the Claude API side of the cost comparison, use the input and output token counts from each call, available as `message.usage` in the Python SDK.